# Decision guide: which Anthropic C# SDK version does an admin tool need?

Find the job that your organization's admin tool does, and use the release listed or a later one.

| Job | Added in |
|---|---|
| Use the Organization API endpoints as generally available (GA) | 12.52.0 (2026-09-30) |
| Use Claude Enterprise analytics, spend limits, RBAC (role-based access control) groups and roles, per-user usage and cost reports, or Plugins and Plugin Marketplaces in the Admin API | 12.52.0 |
| List spend limits | 12.53.0 (2026-09-30) |
| Use telemetry destinations in the Admin API, or the telemetry destination test endpoint | 12.56.0 (2026-10-14) |
| See a Console organization's usage-tier spend cap | 12.57.0 (2026-10-14) |
| Update workspace rate limits through the Admin API | 12.59.0 (2026-10-20) |
| Use User Profiles as GA | 12.59.0 |
| Use organization webhook endpoints or user profile enforcement events | 12.60.0 (2026-10-20) |
| List spend limits with the `workspace_id` filter or the `usage_tier` scope type | 13.0.0 (2026-10-21) |
| Use enforcement status, actions and a filter on user profiles | 13.1.0 (2026-10-21) |

The usage-tier spend cap comes back as a read-only spend limit, so an admin screen should display it without an edit control.

Two deprecated fields also deserve a check. For rate limits, version 12.49.0 (2026-09-18) deprecated `group_type` and added `group`, which carries a `display_name`. For RBAC roles, version 12.54.0 (2026-10-07) deprecated `name` and added `display_name`. New code should read the replacements.